**Archived a whole session and expected `session.thread_terminated` for the main thread. Why didn't it come?**

That event covers child threads only. In Claude Managed Agents (beta), `session.thread_terminated` fires when a child thread in a multiagent session terminates, either because the thread was archived or because it exhausted its retries.

The primary thread is reported differently. Its end, including the case where you archive the entire session, shows up only as `session.status_terminated`. To track both levels by webhook, subscribe to the two events: `session.thread_terminated` for child threads, and `session.status_terminated` for the primary thread and the session as a whole.